**Q: My provisioning script sometimes retries after a network hiccup. If it adds the same workspace to a Claude API telemetry destination twice, do I end up with a duplicate entry?**

You don't. The beta endpoint Add a Telemetry Destination Workspace, `POST /v1/organizations/telemetry_destinations/{destination_id}/workspaces/{workspace_id}`, leaves the destination's workspace list untouched when the workspace is already on it. The response to the repeated call is the entry that already exists, so your script gets back the existing `BetaTelemetryDestinationWorkspace` object for that destination and workspace. That behavior makes a retry of a successful add harmless, and your script doesn't need to check the list beforehand just to avoid duplicates.